**Q: Any way to label Workspaces with a team or environment when creating them through the Claude API? I was going to use keys like `anthropic_team`.**

Use the optional `tags` parameter, but pick a different key. In Create Workspace (`POST /v1/organizations/workspaces`, beta organization API), `tags` holds user-defined tags as string key-value pairs. Keys may not begin with `anthropic`, which rules out `anthropic_team`. A key such as `team` avoids that restriction.

```json
{
  "name": "Search backend",
  "tags": {
    "team": "search",
    "environment": "staging",
    "tier": "2"
  }
}
```

Values are strings, so a number is written in quotes, as `"2"` is above. You can leave `tags` out of the request or pass null.